Reviewers at an energy utility email plugin authors to ask for copies of their files whenever the nightly audit flags something. They can never be sure the copy matches what staff actually run.

The Plugins API for Claude Enterprise organizations delivers the files directly. For each flagged plugin, download the archive of the served version, the one members receive:

```
GET /v1/organizations/plugins/{plugin_id}/versions/{served_version_id}/content
```

An Enterprise Admin API key with `read:plugins` is accepted. If a version that is not served also meets one of the audit's flag tests, download it as well by putting its ID where `{served_version_id}` stands.

Repeat work is avoidable, because the files of a version never change. The job can skip any version already reviewed, unless its `content_scan`, the scan result, has changed since that review.